**Feasibility report: Managed Agents for a C# and Rust engineering group**

*Question put to us.* The group writes its web services in C# and its background tooling in Rust, and it provisions infrastructure with Terraform. Does Claude Platform's Managed Agents feature (agents, sessions, environments and related resources) fit that stack?

*Finding 1: C# is covered.* Anthropic maintains a C# SDK in the `anthropic-sdk-csharp` repository and delivers it as a NuGet package. Its Managed Agents classes are beta and appear as `BetaManagedAgents*` types.

*Finding 2: Rust is covered.* The `anthropic-sdk-rust` repository uses the same `BetaManagedAgents*` type prefix, also in beta. Code gets to agents by calling `client.beta().agents()`, and `api.md` in that repository documents the method signatures.

*Finding 3: Terraform can take part.* Claude Platform documents a Terraform integration among its SDKs, and resources created earlier can be imported. Planning has to go resource by resource, since the necessary credentials vary with the kind of resource and so does its behavior under Terraform.

*Finding 4: a file-based route exists too.* The Anthropic CLI, `ant`, provides `ant apply` for version-controlled files. It covers agents, environments, skills, memory stores, vaults and deployments, with a separate file layout for every kind.

*Finding 5: engineers can watch a session.* The command `ant beta:sessions connect` opens an interactive session viewer that has keybindings and prompts the user to allow or deny tool calls. With `--web` it starts a local viewer, which follows its own rules about its URL and its lifetime.

*Caveat.* The Managed Agents bindings in both SDKs are beta.